Carolina Tavares, Lead Product Manager at the digital bank N26, summed up the bank's rollout of Claude in three words: "Deployment was rapid." Anthropic's customer story adds that for some opportunities, the N26 team moved from initial implementation to testing after only 1-2 weeks, a pace it attributes to Claude's performance and straightforward integration.